Some responses in a 3D-print-shop's order agent are nothing but tool calls, while others carry a sentence for the operator. The developer needs a test that separates the two before deciding when to prod Claude for news.

Anthropic's Python loop for the Claude API uses a flag reset on every step. With `thinking={"type": "adaptive", "display": "updates"}` (beta `thinking-display-updates-2026-08-18`), a `thinking` block with text is a progress update, so two block types count as visible:

```python
spoke = False
for block in response.content:
    match block.type:
        case "text" if block.text:
            print(block.text)
            spoke = True
        case "thinking" if block.thinking:
            print(f"[update] {block.thinking}")
            spoke = True
```

The `if` guards skip empty blocks. A step whose `response.content` has no non-empty `text` block and no non-empty `thinking` block, such as one holding only `tool_use` blocks, leaves `spoke` at `False` and is silent.